**`archive`, `delete` and `redact` by resource type**

`archive`, `delete` and `redact` are spread unevenly over the SDK resources of Claude Managed Agents (beta):

| Removal methods | Resources |
| --- | --- |
| `archive` only | agents, session threads, deployments |
| `delete` only | session resources, memories |
| `delete` and `archive` | environments, sessions, vaults, credentials, memory stores |
| neither, only `redact` | memory versions |

Archiving an agent is permanent. The agent becomes read-only, new sessions cannot reference it, and no unarchive call exists.